Warnings, errors and unusual traffic patterns coming from a tunnel deployment should each raise an alert, which is the log monitoring recommended for MCP tunnels, a Claude Platform research preview. Keeping the software current is handled by following new proxy releases as they appear. The recommended way to fix which image a deployment runs is to pin it by its SHA-256 digest.